**Expressing an eval's sanity checks as Python tests**

An eval for a Claude-powered app pairs a runner, which sends cases through the app, with a grader. Three of the minimum checks before a paid run fit naturally into pytest. In this sketch, `score_full_pipeline`, `judge_passes`, `run_case_with_api_failure` and the upper-case constants are the project's own code, not part of any SDK, and the thresholds are illustrative.

```python
import pytest

def test_oracle_scores_near_100():
    assert score_full_pipeline(REFERENCE_ANSWERS) >= 0.95

def test_null_scores_near_0():
    assert score_full_pipeline(EMPTY_OUTPUTS) <= 0.05

@pytest.mark.parametrize("answer", [
    "",
    "I don't know",
    CONFIDENT_ANSWER_TO_WRONG_QUESTION,
])
def test_judge_rejects(answer):
    assert not judge_passes(QUESTION, answer)

def test_api_error_is_marked_as_error():
    row = run_case_with_api_failure(CASE)
    assert row["status"] == "error"
```

The first two tests are controls. An oracle is the set of reference answers, or an input that must pass, and it should land at roughly 100%. A null is empty output or a constant answer, and it should land at roughly 0%. Both have to travel through runner and grader together, so `score_full_pipeline` must not shortcut either part.

The parametrized test applies when a model acts as judge. A sound judge fails all three inputs: nothing at all, an admission of ignorance, and an assured reply to a question that wasn't asked.

The last test triggers a Claude API error on purpose. The resulting row has to read `status: error`. A row with `grade: 0` in that situation is a runner bug, since it records a failed call as if the app had given a bad answer.